Ranking, comparing, trending and reporting on organic search and website traffic can span more than one data source. Bing Webmaster Tools, PageSpeed Insights, Semrush, Google Business Profile, Google Analytics 4 (GA4) and Google Search Console are among those that a single skill works across, through Windsor.ai. That skill belongs to the Claude marketplace plugin Windsor.ai for Organic Traffic and is named `organic-traffic-insights`.